The `auth:` parameter of `ClaudeLanguageModel` sets the credential in Claude for Foundation Models, the beta Swift package that makes Claude a server-side model for Apple's Foundation Models framework on the OS 27 betas. It takes one of three modes. `.appAttest(clientID:)` is the recommended one, `.apiKey` is useful for simulator iteration, and `.proxied(headers:)` works with your own backend. A key bundled into a shipping app is extractable, so don't release an app that uses one.

```swift
ClaudeLanguageModel(name: .sonnet5, auth: .appAttest(clientID: "clid_..."))

ClaudeLanguageModel(name: .sonnet5, auth: .apiKey("..."))

ClaudeLanguageModel(
  name: .sonnet5,
  auth: .proxied(headers: ["X-App-Token": "..."]),
  baseURL: URL(string: "https://api.yourapp.com/claude")!
)
```